**Which library handles device attestation and token renewal for Claude on Apple platforms?**

Requesting a challenge from Anthropic, attesting a device with Apple's `DCAppAttestService`, and trading the verified attestation for a 1-hour access token take no hand-written attestation code in an iOS or macOS app. One Swift library performs those steps, fetches new tokens as old ones expire, and holds the app's App Attest configuration for the Claude API: Claude for Foundation Models, which Anthropic provides for Apple Foundation Models. As a beta, it needs the OS 27 betas and may see API changes. The flow applies only to traffic bound for `api.anthropic.com`, and neither the Simulator nor hardware lacking a Secure Enclave can perform it.